**OIDC endpoint fields in Claude for Government**

**Authorization URL**, **Token URL**, **Issuer** and **JWKS URL** are the fields in the Claude for Government OIDC single sign-on form that hold the identity provider's OpenID Connect endpoints. A tenant administrator should copy them exactly from the provider's OpenID Connect discovery document, whose address ends in `/.well-known/openid-configuration`. When the provider is Microsoft Entra, the Issuer ends in `/v2.0`.